**Our refactoring bot drafts an approach first and only edits code afterward, thanks to the Agent SDK's plan mode. What's the equivalent once Anthropic hosts the agent?**

Split the work across two sessions. A session in Claude Managed Agents (beta) is one run of an agent that you drive by sending and receiving events. The first session is planning-only: the agent produces the plan for the refactor. Then you create a second session that carries the plan out.

Plan mode is one of the Claude Agent SDK features that become your client's responsibility after migration, so your code creates both sessions and decides when to move from the first to the second. The agent definition and the environment are created once and reused across sessions, so the second session doesn't require setting those up again.